A custom skill reference in Managed Agents on Claude Platform is an entry in the `skills` list passed to `agents.create()`. Its `type` is `"custom"`, and its `skill_id` holds the skill's ID from the Skills API. The `version` field is optional, defaults to `"latest"`, and also accepts a specific version number. In Python, through the SDK's `beta` namespace:

```python
agent = client.beta.agents.create(
    name="Financial Agent",
    model="claude-opus-5-6",
    system="You are a financial analysis agent.",
    skills=[
        {"type": "custom", "skill_id": "skill_abc123", "version": "latest"},
    ]
)
```